A freelance developer named Kenji is building a Model Context Protocol (MCP) server and wants Claude Code to work on it from claude.ai/code. One of his scripts fetches files from a subdomain of modelcontextprotocol.io, and he wonders whether a restricted network will block it.

In a Claude Code cloud environment, the configuration that each cloud session runs in, the default allowed domains contain a Model Context Protocol category with one wildcard entry: `*.modelcontextprotocol.io`. Sessions can reach it when network access is **Limited** and **Allow package managers** is checked, which is how a new environment starts. Kenji leaves both settings as they are.

The default list isn't the reference for organizations with the unified HIPAA configuration applied, whose reachable domains are documented separately. Cloud sessions need a Pro, Max, Ultra, or Team plan, or an Enterprise seat that includes Claude Code.